Asynchronous Python code can call Claude Models on Google Cloud (Anthropic managed) with `await client.messages.create(...)`, and can stream by pairing `async with client.messages.stream(...) as stream:` with `async for text in stream.text_stream`. Setup mirrors the synchronous `AnthropicGoogleCloud` client: pass `project`, `location` and `workspace_id`. The Anthropic SDK class to import for this is `AsyncAnthropicGoogleCloud`:

```python
from anthropic import AsyncAnthropicGoogleCloud

client = AsyncAnthropicGoogleCloud(
    project="your-gcp-project", location="us-central1", workspace_id="wrkspc_..."
)

async with client.messages.stream(
    model="claude-haiku-5-5",
    max_tokens=1024,
    messages=[{"role": "user", "content": "Hello!"}],
) as stream:
    async for text in stream.text_stream:
        print(text, end="", flush=True)
```